The consequential-action gate in the `comments` skill of Anthropic's regulatory-legal plugin (claude-for-legal repository) applies before a decision is logged as "filing", and always before a comment letter or regulator-response draft is produced for submission. The skill tells Claude to read `## Who's using this` in `~/.claude/plugins/config/claude-for-legal/regulatory-legal/CLAUDE.md`. If the role is Non-lawyer, Claude is to ask whether an attorney has reviewed the matter, and it must not log "filing" or produce a submission-ready draft without an explicit yes. Tracking views, deadline reminders and "not-filing / waived" decisions are exempt.